Most employees at Lena's agency have addresses ending in `example.gov`, but the research lab uses `sub.example.gov`. Lena verified `example.gov` for Claude for Government and told the lab it was covered, reasoning that the lab's domain sits underneath the main one.

It isn't covered. Claude for Government treats a subdomain as a domain of its own, so verifying `example.gov` does nothing for email addresses at `sub.example.gov`. Because users are routed to a tenant by their email domain, the lab's domain needs its own verification. As tenant administrator, Lena opens the Identity and access page, enters `sub.example.gov` in **Claim a domain**, clicks **Claim**, publishes the DNS TXT record she is shown, and clicks **Verify now** after it goes live. A tenant is allowed more than one domain.